**A budget conversation about storing files for Claude**

Two engineers at a board-game publisher are planning a rules assistant built on the Claude API. Each player question is one Messages API call, and every call needs the same rulebook PDF.

"Are we sending the whole rulebook with each question?" asked the first.

"No. The Files API lets us upload it a single time. We get an ID back, and each request names that ID as `file_id` in a content block. Nothing is uploaded again."

"So the rulebook is free after the first call?"

"That isn't how the billing works. The file operations are the free part: we pay nothing to upload, list or delete. The content is billed as input tokens when it is used in messages. What we avoid is re-uploading the file, and the token charge for using its content stays."

"We have hundreds of games, some with large illustrated books. Will they fit?"

"One file can be as large as 500 MB. The total is 1 TB, and that figure is for the organization, so every team's uploads count toward it. A file remains stored until someone deletes it, or until its expiry passes if it was uploaded with one. Rulebooks for discontinued games won't vanish unless we arrange it."

"One more thing. The platform group mentioned running Claude through Amazon Bedrock next year."

"Then this design has to be revisited. The Files API isn't available on Amazon Bedrock, and it isn't available on Google Vertex AI either. An application on those platforms can't upload a rulebook this way and point to it with `file_id`."